Vault and vault credential writes from a `limited` cloud sandbox in Claude Managed Agents (beta) fail with 403. The rule covers:

- creating or updating a vault
- creating an `mcp_oauth` or `static_bearer` credential, or updating its `auth`, with no `refresh` block
- creating an `environment_variable` credential or updating its `auth`
- creating or updating a credential in any other way, including changing only `display_name` or `metadata`

Another organization's key gets this 403 in the staged rollout from December 14, 2026. For a key from the session's organization, it starts at a later date.